**Q: Setting up Claude on Azure for the first time. I keep seeing "resources" and "deployments." Are those the same thing?**

They are two different levels. Claude in Microsoft Foundry is organized as a two-level hierarchy. A Foundry *resource* is the outer container, and it holds your security and billing configuration. A *deployment* lives inside a resource and is an instance of a model, the thing your code actually calls through the API.

The order follows from that nesting. Create the Foundry resource first, then add Claude deployments to it. A resource can contain one Claude deployment or several. Creating the resource alone does not give you a model to call, because you have to deploy a Claude model in it to make that model available for API requests.